**Q: I keep seeing `ubuntu-24.04-firewall` in the claude-agent-sdk-python workflows. I figured it's a self-hosted machine and I could swap in some other runner. Fair?**

Neither part holds. `ubuntu-24.04-firewall` is a GitHub-hosted runner, and what sets it apart is that it filters the job's outbound network traffic. In the anthropics/claude-agent-sdk-python repository it is the egress-firewall protection, one of three protections on GitHub Actions jobs that call Claude. Such a job declares it like this:

```yaml
runs-on: ubuntu-24.04-firewall
```

On swapping it, the repository's CLAUDE.md is direct: "Do not move a job that calls Claude to another runner." It also says to keep this protection when you add or edit a workflow.